**`archive` plugins in a hosted `marketplace.json`**

An `archive` is how a hosted `marketplace.json` lists each plugin when an `allowedPluginMarketplaces` entry in Claude Desktop on 3P (third-party deployments) has `source` set to `url`. It consists of a zip `url` plus that zip's `sha256`. Archives must be on the same origin as the manifest, and that host has to be opened on the firewall. A credential is sent only to that host. With the entry below, the zips must also come from `https://plugins.example.com`.

```json
{ "source": "url", "url": "https://plugins.example.com/marketplace.json" }
```